Mei volunteers on an open-source chat host and has free weekends to contribute. She heard that the standard for sending workflow instructions to agents is already published, and she wonders whether anything useful remains for a developer like her.

The Skills Over MCP Working Group measures success by more than its specification, which was achieved with Final SEP-2640. Two further criteria apply to the Model Context Protocol (MCP) Skills extension, which handles agent skills (structured instructions for agent workflows). The implementation criterion calls for SDK and host implementations that pass the applicable conformance scenarios. The interoperability criterion calls for independent MCP servers and clients that discover and load skills consistently. Mei can serve both: get her host to pass the applicable scenarios, and check that it discovers and loads skills from independently built servers.